Whether a drop in a score is coloured as a gain or a loss in a hillclimb `report.html` depends on the direction declared for that metric. The default direction is `"higher"`, meaning larger is preferable; the alternative is `"lower"`. Nothing has to be written for the default case. For the other case, add the optional `better` field to the `Metric` entry, which defines the criterion in the hillclimb/v2 `state.json`.

```json
{ "id": "verbosity", "kind": "float", "better": "lower" }
```